# Code review: a coordinator agent and team spinner tips for Claude Code

The pull request adds frontmatter (the fields at the top of an agent definition) for a coordinator agent, plus one setting.

```yaml
tools: Task(test-runner)
memory: team
```

```json
{
  "spinnerTipsOverride": {
    "tips": "Link the ticket in your commit"
  }
}
```

**On `tools`: approved.** Claude Code 2.1.33 (February 6, 2026) added `Task(agent_type)` syntax in an agent's "tools" frontmatter to restrict the sub-agents it can spawn. Naming our `test-runner` agent type here matches the goal in your description.

**On `memory`: change requested.** The `memory` field, also from 2.1.33, enabled persistent memory for agents with a scope of `user`, `project` or `local`. `team` is not among them. Please pick one of the three:

```yaml
memory: project
```

**On `tips`: change requested.** When `spinnerTipsOverride` arrived in 2.1.45 (February 17, 2026), `tips` was defined as an array of custom tip strings, so wrap the value in brackets. Your description also says the built-in tips should disappear. That takes the optional `excludeDefault: true`, which shows only the custom tips:

```json
{
  "spinnerTipsOverride": {
    "tips": ["Link the ticket in your commit"],
    "excludeDefault": true
  }
}
```

**On the follow-up idea: reconsider.** You suggest letting the coordinator write new files into `.claude/skills`. We run in sandbox mode, and 2.1.38 (February 10, 2026) blocked writes to that directory there. The same release improved heredoc delimiter parsing (heredocs are inline text blocks in shell commands) to prevent command smuggling, so please test on 2.1.45 or later, which covers every release cited in this review.